A Claude skill's text can live directly in a Terraform configuration. A `<<-EOT` heredoc carries `SKILL.md`: first `name` and `description` between `---` lines, then the instructions. Extra `file` blocks add supporting files in the same top-level directory. The Anthropic Terraform provider documents this pattern for its `anthropic_skill` resource:

```terraform
resource "anthropic_skill" "example_skill" {
  display_name = "House SQL style"

  file {
    path    = "sql-style/SKILL.md"
    content = <<-EOT
      ---
      name: sql-style
      description: Write SQL that follows the team's house style.
      ---

      Lowercase keywords, one clause per line, CTEs over nested subqueries.
    EOT
  }

  file {
    path    = "sql-style/conventions.md"
    content = "- lowercase keywords\n- one clause per line\n- prefer CTEs\n"
  }
}
```